**Q: I'm new to this. I opened Claude Desktop's log folder because my local server won't connect, and there are several files. Which one talks about connections?**

Open `mcp.log`. In Claude Desktop's log directory, that file contains the general logging about Model Context Protocol (MCP) connections, including connection failures, so it fits your problem directly.

The directory is `~/Library/Logs/Claude` on macOS, `%APPDATA%\Claude\logs` on Windows and `~/.config/Claude/logs` on Linux. The files beside it that follow the pattern `mcp-server-SERVERNAME.log` serve a different purpose: each one records the stderr output from a single named server, while `mcp.log` covers connections in general.